**Questions and answers: custom tools and `web_fetch` in Claude Managed Agents**

These answers describe the agent object returned by `POST /v1/agents`, which is in beta and requires the `anthropic-beta` value `managed-agents-2026-04-01`.

**What does a custom tool look like in the response?**
It is an entry in `tools` whose `type` is `"custom"`. It has a `name` string, a `description` string and an `input_schema`.

**What goes in `input_schema`?**
It holds a JSON Schema describing the tool's input parameters. The schema's `type` is `"object"`. A `properties` map and a `required` array of strings may accompany it, and each of those can be absent or null.

**Can a URL in a custom tool's result be fetched by `web_fetch`?**
That depends on `url_sources.client_tool_results` in the `web_fetch` config, which sits in the `configs` array of the `agent_toolset_20260401` entry. The field selects the custom tools whose results contribute fetchable URLs. Left unset, it is null, and every custom tool's results count.

**Does the same field cover `web_search` results?**
No. Results of `web_search` and `web_fetch` fall under the sibling field `server_tool_results`, where null allows both tools.

**Which permission policies can a custom tool have?**
It can have `BetaManagedAgentsAlwaysAllowPolicy`, `BetaManagedAgentsAlwaysAskPolicy` or `BetaManagedAgentsAutoPolicy`, the same choices as MCP tools and agent toolset tools such as `web_fetch`. On a custom tool the field can be absent, which means `always_allow`.